Ingrid works at an engineering firm that deploys Claude Desktop with its own model provider. She uploaded a new copy of her estimating toolkit to Cowork this morning, and it performs worse than yesterday's. She didn't keep a backup and considers deleting it to start over.

She should roll back instead. When an organization deploys Claude Desktop with its own model provider, replacing or editing a plugin that you uploaded keeps the version before it, up to 20 of them. A plugin is a package that extends what Claude can do. Ingrid opens hers under **Customize > Plugins**, goes to the **Files** tab, where the kept versions are listed, and selects **Roll back** to put yesterday's version back in use. Deleting would have cost her that option, because removing the plugin removes its versions, too.